**Voyage AI Embeddings: Python Package Compared with HTTP API**

The embeddings guide in Anthropic's Claude Cookbooks repository describes two ways to request text embeddings (vectors of floating point numbers that represent strings) from Voyage AI.

| | Python package | HTTP API |
| --- | --- | --- |
| Entry point | `pip install -U voyageai`, then `vo = voyageai.Client()` | POST to `https://api.voyageai.com/v1/embeddings` |
| API key | Read automatically from `VOYAGE_API_KEY`, or passed as `voyageai.Client(api_key="<your secret key>")` | Required in the header, as in `Authorization: Bearer $VOYAGE_API_KEY`, sent alongside `Content-Type: application/json` |
| Text argument | `texts`, a list of strings | `input`, a single string or a list of strings |
| Other arguments | `model`, `input_type`, `truncation` | `model`, `input_type`, `truncation`, `encoding_format` |

**What they share.** The batch limits are identical on both routes. As the guide describes them currently, a list may contain at most 128 texts, and its total token count may reach 320K for `voyage-2` or 120K for `voyage-code-2`.

Over-length input is handled the same way too. Setting `truncation` to `True` trims texts to the context length before vectorizing, and setting it to `False` raises an error if any text is too long. When it is unspecified (`None`), a slight overrun of the context window is truncated while a significant one produces an error.

**Where they differ.** The guide lists `encoding_format` for the HTTP request body, and the `embed()` signature does not include it. By default (`None`) the HTTP API represents embeddings as lists of floating-point numbers. The value `"base64"` compresses them to Base64 encodings.